**Q: An old service of ours still names Claude Opus 4.1, and another uses Opus 4.5. Is their status the same everywhere we might run them?**

A: It differs by model and by who runs the platform. On the Claude API and the other Anthropic-operated platforms, Claude Opus 4.1 is retired and Claude Opus 4.5 is deprecated. Amazon Bedrock and Claude Models on Google Cloud (Google managed) set their own retirement schedules, so the status on Anthropic-operated platforms doesn't tell you the status there. Check each provider's schedule for those two.

If the services use prompt caching, remember that a replacement model can have another minimum cacheable prompt length. Claude Opus 4.1 has 1,024 tokens, Claude Opus 4.5 has 4,096, and Claude Opus 5.6 has 512.